For tidy logs, a translation agency's glossary-lookup agent wraps every browser result in a helper that prepends the word "Done". That is harmless after a click, but the same helper also handles calls that open and change tabs, where it breaks the expected format.

The browser use tool (`browser_toolset_20260801`) treats its four tab-management members separately: `new_tab`, `switch_tab`, `close_tab`, and `list_tabs`. When one of them succeeds, the `tool_result` content is a single `browser_state` block, the block in which the application reports tab information such as titles and URLs. No text and no image may accompany it.

Every other member, for instance `navigate`, `left_click`, or `screenshot`, returns its usual text or image and may add a `browser_state` block next to it. The helper should check the call's `name` and skip the extra word for those four members.